Tomasz manages tooling for a small game studio. Nobody on his team has asked for a certain connector from the directory yet, but he already knows the studio won't use it and would like to settle the matter now instead of waiting for someone to ask.

He can do that with Set Connector Request Block in Anthropic's beta organization API. The endpoint blocks one directory connector for the organization, and it works whether or not any member asked for that connector, so no prior request is needed:

```
POST /v1/organizations/connector_request_blocks/{directory_connector_id}
```

Tomasz fills in the `directory_connector_id` of the connector he wants blocked. The result is a Connector Request Block for that connector. Should he change his mind later, `DELETE` on the same path removes the block so that members can ask for the connector again.